**Changing which seat type a member holds in Claude Enterprise**

A Claude Enterprise organization that wants to change the seat type assigned to one of its members does not need an Owner to do it. Anyone with the Admin role or a higher one is permitted to reassign seat types for members. The place to make the change is Organization settings > Members.